Model and effort for subagents are a separate decision in a Claude API agent. Subagents are the separate requests that carry out independent subtasks and return their findings, and nothing requires them to copy the main agent's model or effort level. Pick both settings to suit the subtask. Then judge the choice on the entire task's seconds, quality and cost, since a subagent's own numbers are not the measure of success.